An organization with a HIPAA configuration or customer-managed encryption keys may find that its access to three Claude Enterprise features differs from other customers', because Anthropic said availability varies by configuration. That caveat came with the news, dated October 28, 2026, that the features had reached general availability. One of them reports on a team's work in Claude, one collects members' feedback, and one gives a group a shared budget. Their names are smart reports, in-app surveys, and pooled group budgets.